# Service Account or Workspace User: Who Claude Acts As on Google APIs

A `gcp_service_account_key` credential in a Claude Tag Bundle can give Claude either of two identities, and a single optional field, `subject`, decides which. The credential is managed through the Claude Tag API, which is in beta and open only to Claude Enterprise organizations.

| | No `subject` | With `subject` |
| --- | --- | --- |
| Claude acts as | The service account | The Google Workspace user whose email address you give |
| Added prerequisite | None for this field | Domain-wide delegation for the service account |
| Who grants it | Not applicable | A Google Workspace administrator |

Everything else is common to both choices. Claude Tag obtains an access token from Google and attaches it to Claude's request. The required `key` is secret and holds the contents of the service account's JSON key file as one string. The required `scope` holds one OAuth scope, or several with spaces between them. `allowed_hosts` names the Google API hosts that Claude calls, and Google's token host can stay off the list.

This Python SDK call leaves `subject` out, so Claude acts as the service account. The Bundle ID comes first, as a positional argument:

```python
from pathlib import Path
import anthropic

client = anthropic.Anthropic()

credential = client.beta.organization.claude_tag.bundles.credentials.create(
    "capp_011CZkZjLP1cWxj5EtMmdgbq",
    display_name="Cloud Storage reports",
    allowed_hosts=["storage.googleapis.com"],
    auth={
        "type": "gcp_service_account_key",
        "key": Path("service-account-key.json").read_text(),
        "scope": "https://www.googleapis.com/auth/devstorage.read_only",
    },
)

print(credential.id)
```

To act as a person instead, get delegation granted first, then add an entry such as `"subject": "analyst@example.com"` to `auth`.